The discover-brand skill of the Brand Voice plugin tells Claude to stop when zero document platforms are connected. Claude asks the user to connect at least one of Google Drive, SharePoint, Notion, Confluence or Box before running discovery. The skill's reason is that brand guidelines and style guides almost always live on one of these, while Gong, Granola and Slack transcripts are valuable supplements but unlikely to contain formal brand documents.